`jwtToken`, `domain` and `enableLog` are fields of the init config in the Zoom Meeting SDK React Native wrapper. According to the Wrapper API Reference in the partner-built Zoom plugin for Claude, all three are optional, and none of them carries an Android or iOS label. The first two hold strings and the third holds a boolean. In the notation below, the `?` marks a field as optional:

```ts
jwtToken?: string
domain?: string
enableLog?: boolean
```